**Created an MCP tunnel on Claude Platform. It's not in the agent's MCP server picker. Why?**

The picker filters on two conditions, and your tunnel has to meet both. It must belong to the same workspace as the session, and it must have at least one active certificate. Creating the tunnel is therefore not enough to make it appear.

If the tunnel has no active certificate, register a CA certificate for it. If you opened the session in some other workspace, open it in the workspace where the tunnel was created. MCP tunnels are in research preview on Claude Platform, with access available on request.